Tracing system activities for security and compliance monitoring, and automating user provisioning and access controls, were two capabilities that Anthropic promised "in the coming weeks" as of September 10, 2024. The first was to arrive as audit logs. The second was to arrive as SCIM, short for System for Cross-domain Identity Management. Both were listed among the controls of the Claude Enterprise plan announced on that date.